**Adding entries without erasing a teammate's in Claude Code**

A developer who keeps personal permission rules in user settings does not lose them when the team commits rules to shared project settings: both sets of entries take effect. This is list merging, which Claude Code applies whenever one list key, `permissions.allow` for example, is defined in more than one settings file. Merging does not cover everything. The model-related keys `modelSettings`, `availableModels`, `modelPicker`, and `fallbackModel` are each resolved by a separate rule instead of being combined.